**Am I right that Claude can look through Teams meeting summaries as well as chats?**

That's right. Through the Microsoft 365 connector, announced by Anthropic on October 16, 2025, Claude can search three kinds of Microsoft Teams content: chat conversations, channel discussions and meeting summaries. The purposes Anthropic gives are to surface decisions, track project updates and understand what a team has been discussing. A person trying to find out what the team decided on an issue could have Claude search all three kinds of content for it.